**An unanswered call delays the agent's report on a run**

While the primary thread of a Claude Managed Agents (beta) session waits on your client, the agent's turn to review a finished workflow run (the execution of its multi-agent program) is postponed. Async tools let the agent read the ending while such a call is pending. Reaching the budget postpones the turn too. An interrupt may cancel it, and archiving or termination rules it out. The outcome itself is in the `result` of `workflow_run.status_ended`.